A data engineer's coding session in Claude failed once on her Mac, then the next one worked. Her administrator sees a block in the security log and figures it can wait a few weeks.

Waiting has a cost. In Claude Desktop on third-party (3P) on macOS, a Code session can start the agent helper (the signed binary that runs chats, tasks, and Code sessions) from a copy in the `claude-code-fixed` folder. When security software blocks the copy, one Code session can fail to start. The app then launches the helper from its regular `claude-code` path until the user restarts the app.

If the copy is still blocked the next time Claude Desktop checks it, the app uses no copy for 90 days, even if the folder is allowed during that period. The administrator should promptly allow the signing identity (Team ID `Q6L2SF6YDW`) or the whole `claude-code-fixed` folder.